**Dynamic workflows on a team of agents: the rule and its two exceptions**

Dynamic workflows, which let a Claude Managed Agents (beta) agent start phased background runs of many agents, are recommended on for any team, meaning any agent that uses other agents. Two reasons justify leaving them off: a decision not to use workflows, or a need to keep the agent's cost down. A general description of the job counts as neither, and silence about workflows is not a refusal. Turning them off takes an explicit `workflows: {"type": "disabled"}` in the `multiagent_20261001` block.